# Design note: which configuration governs a Code session

Code sessions in Claude Desktop on Claude for Government can be shaped by the organization's Config page and by Claude Code's own managed settings, if the agency deploys those to the same devices.

**Baseline.** On macOS and Linux, the app builds an operating-system-level sandbox for shell commands from **Allowed network hosts** and **Allowed workspace folders**. It is active when either setting restricts access, as the defaults do.

**Precedence.** Where the organization's Claude Code settings reach Code sessions, they replace the policy in the device's managed settings, such as hooks and permission rules, apart from keys Claude Code reads from every admin source. The restrictions Claude Desktop applies as managed policy also hold, unless the organization's settings override them. Where the organization's settings do not reach, `parentSettingsBehavior` in the managed settings decides whether those restrictions, including the sandbox, still apply.

**Turning the sandbox off.** Container-based Linux environments, such as cloud development workspaces, can produce `bwrap` errors when the sandbox fails to start. The remedy is **Shell command sandbox** set to **Off** (Config page, **Claude Code** section, **Advanced settings**) at a level such as a directory group. **Off** reaches Code sessions where the organization's Claude Code settings do. It follows those members to all their devices and to the Claude Code command-line tool. Their commands run under the permission mode they select, and the two allow settings no longer confine what the commands reach or change.

**Session location.** Sessions are local by default. SSH remote sessions require the agency to allow specific hosts in the device's managed settings. On Windows devices set up through device management, sessions inside a Windows Subsystem for Linux (WSL) distribution are off by default.